**Export and import between computers** lets Claude for Government members move Claude Desktop data to another machine, and two administrator roles can set it. A tenant administrator, who manages the agency's whole deployment, can set it for the entire tenant and can lock it. An organization owner can set it for their own organization. Either role can also set it for a single directory group.